**Q: I'm new to Claude Code's agent view and I deleted a session from the list that I now want back. Is it gone for good?**

Deleting it from the list does not put it out of reach. In Claude Code 2.1.212, typing `/resume` in the agent view began opening a picker of past sessions, and the picker includes sessions deleted from the list. Open the agent view and type:

```
/resume
```

Then choose the session you want. Claude Code resumes your pick as a background session.